A call to the Claude Compliance API's "List local sessions" endpoint returns at most 100 sessions unless the client asks for a different cap. Any cap from 1 up to 500 is allowed, so 500 is the most that a single response from `GET /v1/compliance/apps/sessions/local` can hold. The query parameter that controls this ceiling is `limit`, and leaving it out keeps the default of 100.